Longtime members of a knitting-pattern library log in with passwords, and some want to attach their Claude account from the settings page. The developer is about to paste in the same link that the public login page uses.

This is one of three cases that change Step 1 of Sign in with Claude, the beta feature whose first step redirects the browser to `https://auth.claude.com/oauth/authorize`. When the user is already logged in to your product and is adding Claude as a login, start from a form, not a link. The settings page therefore needs a form.

The other two cases may apply as well. To keep the authorization URL's values out of the browser, send a pushed authorization request, which adds a request from your back end. If the app will need a new ID token later, ask for a refresh token.